**Is the Zoom Probe SDK something I run during a call to monitor quality, or does it come in earlier than that?**

It comes in earlier. The probe-sdk skill in the partner-built Zoom plugin, part of Anthropic's knowledge-work-plugins repository on GitHub, describes the Zoom Probe SDK as a web diagnostics SDK meant for use before meeting or session workflows. It validates three things: media devices, network quality and browser capability. The Zoom plugin itself is a Claude plugin for planning, building and debugging Zoom integrations, and its Probe SDK overview links to further pages such as a Diagnostic Page Pattern, a Comprehensive Network Pattern and Common Issues.